Compose Outreach is the drafting feature of the Common Room plugin for Claude. It produces three kinds of draft: emails, call scripts, and LinkedIn messages. The plugin's listing in the Claude marketplace says these drafts are grounded in a contact's real activity and signals, and the signal data it describes covers product usage, engagement and intent.